# Planning Exercise: Sorting Five Kinds of Traffic on Claude Platform

Suppose a product team sends five kinds of requests to Claude and wants a smaller bill with the same quality. The sorting rule is short: whatever nobody is waiting on goes through the Batch API, and the rest stays interactive. The Batch API returns results at some time within 24 hours and charges 50% less for each token, cached or not.

| Traffic | Is someone waiting? | Route |
| --- | --- | --- |
| In-app assistant replies | Yes | Interactive |
| Weekly evaluation suite | No | Batch API |
| One-time backfill over old records | No | Batch API |
| Requests that use fast mode | Either | Cannot be batched |
| Overnight job built as a Claude Managed Agents session | No | Cannot be batched |

The last two rows come from the exceptions. Batching works alongside most cost levers, but fast mode, message threads and Claude Managed Agents sessions are all excluded. An idle audience is therefore necessary for batching but does not guarantee it.

What about the traffic left outside the batch? Other free wins, such as prompt caching and a prompt audit, are separate levers from batching. Beyond those, the team reaches the levers that decide where one model sits between cost and intelligence: which model it picks, which effort level it sets, whether failed attempts are re-run at a higher setting, what budgets and caps it imposes, and an elapsed-time clock. Unlike routing work to the Batch API, these are tradeoffs, so the team should watch quality as well as spend when it changes them.